# Support thread: "My status question got no reply, and my outcome got a 400"

**Customer:** Our Claude Managed Agents session has async tools on and sat idle with the stop reason `requires_action`, waiting on one of our calls. We sent a `user.message` and saw no `agent.message`. Then a `user.define_outcome` came back as a 400. Is the session broken?

**Engineer:** Neither symptom means that. At `requires_action`, an async tools session takes a `user.message`, optionally followed by a `system.message` in the same request. Some requests are still rejected with a 400 in that state, including `user.define_outcome` and a `user.message` sent together with a `user.interrupt`. A message at the session's budget is rejected too.

**Customer:** So where is the reply?

**Engineer:** Its timing isn't fixed. The agent might respond before or after the open calls end, or wait until one of its scripts (which make the tool calls) gives output. Text in a response that also starts a script or waits for one might have no `agent.message` event. Asking outright makes a report more likely. In Python:

```python
client.beta.sessions.events.send(session.id, events=[{
    "type": "user.message",
    "content": [{"type": "text", "text": "Please report your progress now."}],
}])
```

Your call still needs its answer: apart from after some stops, a message neither answers nor cancels a call.

**Customer:** Could the agent have refused?

**Engineer:** Look at `stop_details.type` on that idle. A refusal is reported only on an idle, as `refusal`, and `requires_action` idles count. Read `session.error` events as well. With scripts open, the idle might never arrive, and a quiet `running` session can need a `user.message` or a `user.interrupt`.

**Customer:** And once an outcome is defined?

**Engineer:** Its evaluation waits until no script is open or a stop ends the turn.